**I'd like to script my Claude Code background sessions without opening the agent view screen. How do I refer to a particular one?**

Use its short ID. Every background session, meaning a Claude Code conversation that runs without a terminal attached, has one. Claude Code prints the ID when you start a session with `claude --bg`. If you missed it, look in `~/.claude/jobs/`, where each session's directory name is its ID. Shell commands take that ID, which suits scripts or any time you'd rather skip agent view (research preview):

```bash
claude logs <id>
claude attach <id>
claude stop <id>
```

These print recent output, attach to the session in your terminal, and stop it.